**Domain claims and their effect on user preferences**

A domain claim asks people either to move their personal account's data into an organization or to start fresh without it. The Claude Compliance API user preferences endpoint (beta, Claude Enterprise only) withholds both `conversation_preferences` and `cowork_global_instructions` for a member who chose to start fresh or missed the claim's response deadline. The third trigger is having started to move personal account data into an organization before September 1, 2026 (UTC), with or without a claim and even if the move never finished. The claim or move can involve any organization, including one outside your parent organization.